Two weeks before quarter end, Mei, who sells commercial insurance, is uneasy about her largest opportunity. She wants to know how healthy it is, what still blocks it, whether other deals are quietly going wrong and how badly a delay would hurt.

Each question has a skill in Anthropic's Sales plugin, from the anthropics/knowledge-work-plugins repository. `deal-review` is a deep-dive on one opportunity, giving a health score, risks, qualification gaps and next actions. `deal-advance-gap` lists what is missing to move a deal to the next stage and to close, with owners and dates. Looking across her whole book, `deal-signals` raises alerts on deals gone quiet, slipping close dates, champion changes and competitor mentions. Finally, `deal-slip-scenario` models the effect on her number if a deal slips, shrinks or is lost.